One `user` message holding both `tool_result` blocks is the history pattern that maintains parallel tool use in the Claude Messages API. After an assistant turn containing two `tool_use` blocks (tool calls), the conversation should look like this schematic, where the names stand for full blocks:

```json
[
  {"role": "assistant", "content": [tool_use_1, tool_use_2]},
  {"role": "user", "content": [tool_result_1, tool_result_2]}
]
```

Splitting `tool_result_1` and `tool_result_2` across two consecutive user messages is wrong and reduces parallel tool use.